On Claude Opus 5.6 and Claude Sonnet 5.6, an app that streams a thinking summary (a readable account of Claude's reasoning) receives it only once the reasoning is over. Streaming the summary works in the Claude API, yet on these two models it doesn't cover the time spent reasoning. An app that wants a brief line of status on screen during that time should use thinking titles.